The maker of a grant-writing assistant has been getting useful mid-task plans from Claude Opus 5. She now wants the drafting model upgraded to Claude Opus 5.6 and assumes the older planner will be rejected.

It won't be. Her setup uses the advisor tool, a beta Claude API feature where an executor (the request's top-level `model`) consults an advisor (the `model` in the tool definition). Five models can all advise each other in any direction: Claude Opus 5, Opus 5.5, Opus 5.6, Fable 5 and Mythos 5. So `claude-opus-5` stays valid with a `claude-opus-5-6` executor, and would be valid with `claude-fable-5` too.

The limit sits below that group. None of these five executors accepts a Sonnet, Haiku or Opus 4.x advisor, so swapping in `claude-sonnet-5-6` or `claude-opus-4-8` returns a `400 invalid_request_error`.